In a team chat at a language-tutoring startup, a new hire wrote that tool-call approvals "probably come with their own data rules" separate from the rest of the agent product. The lead developer wanted to correct the message before it ended up in the onboarding notes.

Permission policies, which control which tool calls can run, are part of Claude Managed Agents (beta) and have no separate status. Managed Agents is not eligible for HIPAA, and that exclusion covers every Managed Agents sub-feature. It is also not eligible for zero data retention (ZDR). The ZDR rule has exactly one exception: self-hosted Managed Agents under Legacy ZDR. That exception concerns ZDR only and does not change the HIPAA status.

The corrected note reads: "Managed Agents, permission policies included: HIPAA not eligible; ZDR not eligible, except self-hosted under Legacy ZDR."